**Q: I've run sales teams on HubSpot for years. I assume a Claude plugin like HubSpot Sales only reads from the CRM, so my reps would still have to re-enter their work in HubSpot. Correct?**

That assumption is mistaken, according to the plugin's listing in the Claude plugin marketplace. The HubSpot Sales listing ends its description with the sentence "Everything writes back to HubSpot." The claim follows a list of the plugin's skills, which include importing contacts and deals into HubSpot and logging calls and updating records from a description of what happened. On the listing's account, then, work done through the plugin in Claude is written back to HubSpot.